The beehiiv connector for Claude offers several tools beyond those for automations, posts, communities and podcasts. Three of them begin with get: `get_ad_report`, `get_asset` and `get_author`. The others in this group are `discover_publications`, `duplicate_product` and `generate_image`. The connector links a user's beehiiv workspace to Claude, and its page in the Claude marketplace shows these six names in its list of tools.